# How Claude Code learns about a codebase

Developers who first meet Claude Code, Anthropic's coding tool, often ask whether it starts by indexing their repository. It does not. Claude Code builds no index of the entire codebase, and it keeps no vector database of information about the code. (A vector database stores text as numerical representations so that similar passages can be looked up later.)

Two things take the place of an index. One is a system prompt, the standing set of instructions that Claude Code works under. The other is a series of tools that it can use to move around a codebase on command.

When Claude Code needs to understand something about a project, it puts those tools to work at that moment. It runs a search tool over the codebase, and it reads files on command. Suppose a developer asks where a project validates email addresses. Claude Code would search the code for the relevant logic and read the files in question, and it would consult no stored summary of the repository along the way.

Anthropic finds this on-demand approach more effective and more flexible than full codebase indexing. Its reason is that Claude Code is very good at knowing how to sift through a codebase and collect the context it needs on the fly.

**Check your understanding**

1. Does Claude Code store information about your code in a vector database? No.
2. What does it have in place of an index? A system prompt and a series of tools for navigating the codebase.
3. How does it find information? It searches with a search tool and reads files on command.